**Say which organization and which channel**

Tomasz, an operations lead at a publishing house, drafts a note to Anthropic: "Claude can't get into our cloud storage. Please help." His colleague points out that the note doesn't say whose Claude or where.

The failing connection was set up through **Federated agent access** in Claude Tag, the admin feature that connects Claude to a gateway, AWS role, Google Cloud identity, or authorization server. If no troubleshooting entry resolves such a problem, it goes to your Anthropic account team, and the report should state your organization name and the channel where the problem happened.

Tomasz adds both, along with the time of the failing request and its time zone, the error text Claude reported, and the log record from his own side. He leaves the token out, because a token is never sent.